Switching off Claude Code's prompt cache for an organization takes a small piece of JSON. The outer object has a key named `env`, and under that key the variable `DISABLE_PROMPT_CACHING` maps to `"1"`, written as a string in quotes. The effect reaches every model: the API no longer reuses previously processed context, which makes turns slower and more costly. An administrator saves this pattern in managed settings, in the file `managed-settings.json`:

```json
{ "env": { "DISABLE_PROMPT_CACHING": "1" } }
```